Priya maintains a Python support bot and wraps every Claude call in a hand-written timer that logs milliseconds to a file. She wants real traces without touching each call site. The `anthropic` Python SDK's OpenTelemetry tracing, which is in beta, does this. The SDK emits spans (timed steps with attributes) into the global tracer provider, the object that creates spans and hands them to span processors. She installs `opentelemetry-sdk` and an exporter, because the `anthropic` package depends only on `opentelemetry-api`, which records nothing by itself.

```python
provider = TracerProvider(resource=Resource.create({"service.name": "otel-cookbook"}))
memory_exporter = InMemorySpanExporter()
provider.add_span_processor(SimpleSpanProcessor(memory_exporter))
trace.set_tracer_provider(provider)

client = anthropic.Anthropic()
```

The client takes no tracing arguments. Order matters: `trace.set_tracer_provider(provider)` has to run before the first call she wants traced.